# Questions an Owner Might Ask About a Reorder Line

These answers describe the inventory-planner skill in Anthropic's small-business plugin, from the GitHub repository anthropics/knowledge-work-plugins. Velocity here means units sold per day.

**Why does one item show two sales rates?**
When an item is running hot, its line carries both rates, each with a label. The run-out is calculated on the fast rate, since being late loses the sale. The order is sized on the slower 28-day rate, since a spike lasting one week does not justify buying a pallet. In the skill's filter example those rates are 5.8/day over 7 days and 4.1/day over 28 days.

**Which rate goes into the order formula?**
The 28-day rate, named `sizing_velocity`, and never the hotter 7-day one:

```
target    = (60 + lead_time_days) × sizing_velocity
order_qty = target − stock_on_hand − units_on_order
```

**What if the spike is real?**
The owner can say so, and the order gets resized in one step.

**Why is lead time added to the 60 days?**
Stock must last from the day it lands until the next order lands. Sizing for 60 days alone would leave the business short by the length of the lead time on every cycle. With a 3-day lead time, the filter's target covers 63 days, which is 258 units at 4.1/day.

**Why not just state the quantity?**
The skill's reference explains that an owner can approve a line with visible math in about ten seconds. A bare figure such as "order 240" gets rebuilt by hand every time.